**Q: Claude Code routines are only for Team and Enterprise customers, aren't they? I'm on Pro.**

No, Pro was included. At their April 14, 2026 research preview launch, routines were available to Claude Code users on Pro, Max, Ultra, Team and Enterprise plans. The condition was having Claude Code on the web enabled. A routine is a Claude Code automation configured once and then run on a schedule, from an API call or in response to an event. There are two ways to create one: go to claude.ai/code, or type this command in the Claude Code CLI:

```
/schedule
```

Daily run limits differ by plan, and Anthropic set the Pro limit at up to 5 routines per day.